Given the ID of a file, such as one that a Claude Managed Agents agent wrote to `/mnt/session/outputs/`, a developer may want information about the file without downloading it. The Files API answers that with a `GET` request to `/v1/files/{id}`, with no `/content` suffix. In the SDK's beta namespace, the operation is named `retrieveMetadata` (TypeScript-style naming) and takes the ID:

```ts
const metadata = await client.beta.files.retrieveMetadata(id);
```